**How do I verify the `server` and `claude` files I downloaded for preinstalling on Claude Desktop SSH hosts? I assume both manifests are signed.**

Only Claude Code's is. Verify Anthropic's signature on Claude Code's `manifest.json` first. Then, in the download folder, with `HELPER_BUILD` and `CODE_BUILD` set to the builds you downloaded (such as `linux-amd64` and `linux-x64`), run:

```bash
jq -r --arg b "$HELPER_BUILD" '.platforms[$b] | "\(.checksum)  claude-ssh.zst\n\(.binarySha256)  server"' helper-manifest.json | sha256sum -c
jq -r --arg b "$CODE_BUILD" '.platforms[$b] | "\(.checksum)  claude"' manifest.json | sha256sum -c
sha256sum server claude
```

Expect `claude-ssh.zst: OK`, `server: OK` and `claude: OK`, followed by the checksums of `server` and `claude`. Keep those two values to compare on the host after installing. Because the remote server's manifest (`helper-manifest.json`) isn't signed, its checksums show only that your copies match what `downloads.claude.ai` served.